**Q: How far off can a cost projection for an untested Claude model be?**

Far enough that a single number proves little. Measured projection errors have run about 2× on the optimistic side and 2.8× on the pessimistic side. In an eval-driven cost search over Claude model tier × effort, a bare point estimate therefore cannot establish that a tier is too expensive for the grid. Consider the whole error band: a tier can leave only if no projection inside it puts the tier's low-effort cell below the next tier down's medium-effort cell, and even then only when no token-economy evidence suggests the tier closes the gap for your workload.